**Organization match for probe credentials**

`drop_block_probe.py` replays need an API key from the organization that produced the captured conversations. The Python script measures preserved thinking, the Claude API check on models such as Claude Fable 5.2 that compares each thinking block with the history before it. A key or workspace dedicated to the test inside that organization is ideal. Under another organization's key the capture is not diagnosed, and the run reveals nothing about how the application's conversation code edits its history.